**Tool search on Google Vertex AI**

Tool search in Claude Code was re-enabled on Google Vertex AI in version 2.1.221, released August 4, 2026. The improvement came with a model condition: it applied to Claude 4.5-generation models and newer ones. Models from generations before Claude 4.5 were not part of what the release re-enabled on Vertex AI.